Marisol translates legal correspondence for a living and has noticed that her Claude conversations stretch from breakfast into late evening. She wants something to interrupt the habit, but a browser extension that blocks sites outright once cost her a deadline, so she refuses anything she cannot override. Claude offers two optional controls for this: break reminders, which nudge her after a chosen amount of daily time with Claude, and quiet hours, which add light friction during windows she has reserved for other things. Neither one is a hard lock, so a rush job can still go ahead. Both are in beta on Free, Pro, Max, and Ultra plans. She turns them on in Claude on the web or Claude Desktop under Settings > Wellbeing, named Settings > Time and focus in the older layout.